# The Plugins API: What It Covers

The Plugins API is the administrative interface that a Claude Enterprise organization uses to manage its plugins programmatically. It serves six purposes: taking inventory of the organization's plugins, publishing plugins and new versions from the organization's own pipelines, choosing which version members are served, controlling who can use each plugin, downloading plugin files for review, and checking a Git marketplace before it is connected.

## Who can use it

Only organizations on a Claude Enterprise plan have access. Claude Platform (Claude Console) organizations cannot use the Plugins API, and neither can organizations with HIPAA readiness enabled.

## How it is organized

Eighteen endpoints are spread over five resources:

| Resource | Endpoints | Purpose |
| --- | --- | --- |
| Plugins | 5 | List, upload, look up, choose the served version, delete |
| Plugin versions | 4 | List history, upload, look up, download files |
| Installation settings | 3 | Read, set or remove who can use an organization-owned plugin |
| Shares | 1 | Read who a member shared their own plugin with |
| Plugin marketplaces | 5 | Find, look up, set a default, validate content |

## Where it stops

Three boundaries define the edge of the API. The first is usage reporting: the question of which plugins and skills members use, and how often, belongs to the Analytics APIs. The second concerns plugins that Anthropic publishes. These are absent from the Plugins API inventory, although the Analytics APIs report their usage. The third is the life cycle of a marketplace. Creating a marketplace, connecting it to a repository and deleting it all happen in claude.ai, so a pipeline can check marketplace content through the Plugins API but the connection itself is made in claude.ai.